A reviewer on a commercial plan opens a generated provider letter and finds a warning above everything else. He asks whether it belongs there and what it means for his case.

It does belong. The Decision & Notification subskill of the Prior Authorization Review Skill, in Anthropic's anthropics/healthcare repository, requires every notification letter to carry this disclaimer prominently at the top, before any other content:

```
⚠️ AI-ASSISTED DRAFT - REVIEW REQUIRED
Coverage policies reflect Medicare LCDs/NCDs only. If this review is for a
commercial or Medicare Advantage plan, payer-specific policies were not applied.
All decisions require human clinical review before finalization.
```

The warning applies directly to him. The coverage policies used reflect Medicare LCDs/NCDs only, so his commercial plan's own payer-specific policies were not applied. The same holds for a Medicare Advantage review. Whatever the plan type, the decision requires human clinical review before it is finalized.